`MemoryToolHandler` is the Python class that the Claude Cookbook notebook on context engineering (published March 20, 2026) defines as a storage backend for the Claude API memory tool, `memory_20250818`. The tool is client-side: Claude issues memory commands and the application executes them. The demo creates one handler and passes it to `run_research_session`, a helper that belongs to the notebook, along with the task prompt `S1_TASK`, a limit of 15 turns and a log label.

```python
memory = MemoryToolHandler()

memory_s1 = run_research_session(
    S1_TASK,
    memory_handler=memory,
    max_turns=15,
    label="memory/s1",
)
```